Version 7 Zoom tokens are subject to a tolerance mechanism, and an error results once a refresh token has been used more than the maximum number of times allowed. Tokens of version 8 and later are unaffected because they do not use that mechanism. Reconfiguring the tolerance range takes help from Zoom, according to the Zoom plugin's `oauth-errors.md` file. The message is "The token ID is out of the token tolerance range.", returned as OAuth error 4740.